**Q: We boost some posts and run ads too. I assumed the Instagram Insights – Automations.app plugin would just lump those results in with everything else. Does it?**

The plugin has a skill specifically for keeping them apart. In Instagram Insights – Automations.app, listed in the Claude marketplace, instagram-organic-vs-paid separates organic Instagram performance from boosted posts and paid Meta Ads reporting. Organic performance means results from content without paid promotion. The skill sets that apart from two paid categories, boosted posts and Meta Ads reporting, which matches your mix of boosts and ads. It is one of nine read-only skills for professional accounts, and it works from authorized exports or data already available in your host.